**Who wrote the stateless MCP proposal, and which PR is it?**

The Model Context Protocol (MCP) proposal you mean is SEP-2575, "Make MCP Stateless", created on 2025-06-18. Five people are credited as authors: Jonathan Hefner (@jonathanhefner), Mark Roth (@markdroth), Shaun Smith (@evalstate), Harvey Tuch (@htuch) and Kurtis Van Gent (@kurtisvg). Kurtis Van Gent is listed twice, because he was both a co-author and the sponsor. The matching pull request is #2575 in the `modelcontextprotocol/modelcontextprotocol` repository on GitHub, at https://github.com/modelcontextprotocol/modelcontextprotocol/pull/2575, so the PR and the SEP share one number.